# Worked example: an administrator disables the default model

Ana and Ben use Claude Code on Google Cloud's Agent Platform (formerly Vertex AI). Neither has pinned a model or configured a fallback model chain. Ana ran plain `claude` and got the default primary model, `claude-opus-5-6`. Ben ran `claude --model claude-opus-5-6`. While both work, an administrator disables that model in Model Garden.

**Ana's session continues.** Agent Platform rejects the model as unavailable, and Claude Code switches her to another one. She sees a message that opens with `Switched to <fallback> because <model> is not available`. A model that isn't served in her region would trigger the same switch.

**Ben's request fails.** His session is still on the specific version he started it on, and without a chain that case doesn't switch. Failure would also follow if a session were on a pinned model, if `/model` had last been set to a specific non-default Sonnet or Opus version such as Opus 4.8, or if none of the models Claude Code tries were available. In auto mode, the candidates are limited to models that auto mode supports on Agent Platform. With a fallback chain configured, Claude Code would have moved Ben to his configured fallback.

**Ben recovers.** He runs `/model`, highlights a model available in his project and region, and presses `s` to switch this session.

**The model returns.** Ana restarts while it is still disabled, so the startup model checks record a refusal, which Claude Code can remember on her machine for up to a day. The administrator then re-enables it. Because it is a current default, Ana gets it back by starting Claude Code at least ten minutes after the last check. Setting `CLAUDE_CODE_SKIP_MODEL_ACCESS_MEMORY=1` would have prevented the refusal from being remembered.